# Worked example: keeping a Mac fleet on one organization's Claude Desktop settings

An IT administrator manages Macs that run Claude Desktop 2.37337.0 or later under the company's Enterprise Admin Console settings. One employee signs out and sets up a personal inference provider in the app. The console couldn't prevent this: Claude Desktop applies the settings locally and keeps the sign-in in the user's own application data directory. Deleting the app data would have taken the device off the settings too.

**Device step.** The Macs already have a machine profile for Claude Desktop, so the administrator adds `forceLoginOrgUUID`, holding the company's Claude organization ID, to that same profile. A colleague who works from the Claude Desktop configuration template sets the key through **Required organization** instead.

**Results after the app restarts:**

- A Mac that was already on the company's console configuration stays on it.
- A contractor also belongs to a second organization that uses the admin console. The app ignores that organization's console configuration.
- A few Macs have a profile that also sets an inference provider. Those run on that provider unless a user signs in with a claude.ai account.

**Network step.** At the secure web gateway (a firewall would serve as well), the administrator blocks inference endpoints other than those of the company's provider. Blocking `api.anthropic.com` and `claude.ai` isn't an option, since the app needs both. Tenant restrictions limit those two hosts to the company's Claude organizations, and the administrator includes the admin console organization among them.